The worker-classification skill of Anthropic's employment-legal plugin includes five intake questions under "Economics" for a proposed worker engagement. Claude is to ask how the person will be paid (hourly, daily or fixed project fee) and whether the company provides equipment, tools or software or the worker uses their own. It is also to ask whether the engagement is exclusive, whether the worker bears any financial risk by being able to profit beyond the fee or lose money, and whether the worker has their own business entity, such as an LLC, S-corp or sole proprietorship.